**Q: If people type the client name freely into our usage tag, we'll get five spellings of every client. Can Claude Desktop on 3P give them a fixed list? We have about 600 clients.**

It can. Add the optional `values` field to the tag in the `usageTags` setting, and users choose from that list. Without the field, they type any text.

```json
{ "name": "team", "values": ["Audit", "Tax"] }
```

A tag can have up to 1,000 values of up to 80 characters each, so 600 clients fit. In Claude Desktop 20.10192.0 or later, you can enter the values in the in-app configuration window, either typing one per line or adding them from a file with **Import CSV**. Usage tags are a beta feature that requires Claude Desktop 18.57950.1 or later.